`test-hook.sh` in the plugin-dev toolkit's hook-development skill has five listed features for testing a Claude Code hook script. It sets up the proper environment variables, `CLAUDE_PROJECT_DIR` and `CLAUDE_PLUGIN_ROOT`. It measures execution time and validates the output JSON. It shows exit codes along with their meanings, and it captures environment file output.

```bash
./test-hook.sh my-hook.sh test-input.json
```